**Q: I assumed Claude Code reads every `CLAUDE.md` in my repo when it starts. I put rules in `packages/api/CLAUDE.md` and they're being ignored. Bug?**

It isn't a bug; the assumption is mistaken. Claude Code loads `CLAUDE.md` files in subdirectories on demand, not at session start. Until `packages/api/CLAUDE.md` has loaded, its instructions will seem ignored. For the same reason, subdirectory files don't appear in the breakdown from `/context`, the command that shows what occupies the context window.

To load it, ask Claude to read another file in that subdirectory, such as any source file under `packages/api/`. That read loads the subdirectory's `CLAUDE.md`.